# Troubleshooting: the marketplace validated cleanly, but members lack the plugin

**Applies to:** Claude Enterprise organizations that check a Git plugin marketplace with the Plugins API (`validate_repository` or `validate_archive`) and have content scanning turned on.

**Symptom A.** A plugin just added to the marketplace never reaches members, although the validation report listed nothing under `plugin_errors`.

**Symptom B.** An existing plugin was updated in Git, yet members still receive the earlier version.

**Why a clean report allows this.** Validation is narrower than synchronization. It repeats only the content checks that a synchronization begins with, and it never runs the content scan. A plugin with no reported errors can therefore fail or be skipped later. Files that the scan cannot check are one case where validation stays silent.

**What synchronization does with such files.**

| Plugin | Outcome while content scanning is on |
| --- | --- |
| New to the marketplace (symptom A) | It is stored, but its scan ends `errored`, which withholds it from members. |
| Update to an existing plugin (symptom B) | It is skipped if the synchronization finds the problem, and the served version stays as it was. |

**Where to look.** Search the report's `plugin_warnings` for `marketplace_sync_plugin_not_scannable`. That code is validation's estimate that the files are too repetitive for the scan. Warnings do not turn `valid` to `false`, so a pipeline that reads only `valid` misses it. The warning's absence proves nothing, because a scan can end `errored` without it. Its presence also does not show that scanning is enabled, since organizations that do not scan plugins receive it too.

**Fix for repetitive content.** Remove or shorten the repetitive file, often a log or data file.